**When outside text looks like the awaited answer**

Imagine a ticket whose body reads like an approval, reaching the agent while its real approval call is still unanswered. The agent might accept the ticket's words as that call's result. A risky step guarded only by how the agent interprets a result would then be exposed, so don't depend on that interpretation. The confusion can arise while a call is open under async tools, the script-called tools of the Claude Managed Agents beta (`managed-agents-2026-04-01`).